A developer reading through Anthropic's skill-creator plugin noticed that its workflow hands some jobs to helper agents. She wanted to know where those helpers get their instructions and when the instructions are loaded.

The skill-creator skill, in the `anthropics/claude-plugins-official` GitHub repository, keeps them in its `agents/` directory. That directory contains instructions for specialized subagents, which are separate agents that Claude spawns for a particular job. It has three files:

- `agents/grader.md`, on evaluating assertions against outputs
- `agents/comparator.md`, on blind A/B comparison between two outputs
- `agents/analyzer.md`, on analyzing why one version beat another

The skill's SKILL.md tells Claude when to open them: "Read them when you need to spawn the relevant subagent." Each file is therefore tied to its own job. If a blind comparison is the next step, the comparator file is the one Claude is told to read.